**Order of operations for a role-based permissions rollout on Claude Enterprise: turn on features first, move people first, or build roles first?**

Build the roles first. Create your custom roles, the permission sets that decide which capabilities each group of members gets, before you enable any features and before you migrate any members to the "Custom" role.

The reason is timing. With the roles already defined, they are ready to enforce access the moment a feature turns on. For example, if you plan to give Claude Code to Engineering and Cowork to Marketing, define both roles under Organization settings > Roles, and only afterward enable those features at the organization level and start changing members' roles.